The Privacy admin permission, set to View or Manage on a custom role, is what a member with the "Custom" role needs to open the Data and privacy page in Claude Enterprise organization settings. Sensitivity labels fall outside this permission. Connecting a Microsoft Entra tenant and choosing which labels to block are tasks that remain Owner-only, whichever Privacy level the role holds.